**Platform client requirements in REVIEW.md (anthropic-sdk-csharp)**

A platform client, in the `REVIEW.md` of anthropics/anthropic-sdk-csharp, is a class deriving from `AnthropicClient`. The repository's own rules require it to have all of the following, and lacking any of them is reported as Important. It has this member:

```csharp
ShouldAutoResolveCredentials => false
```

It overrides `WithOptions` to return a new instance of the same class built with the same credentials. It also sets `BackendAdaptationHandler` and `OpenTelemetrySource` in both the public constructor and the private constructor that `WithOptions` calls.